**What users see after Claude Desktop moves to Console sign-in**

Kofi, a mobile developer, opens the Claude app after an IT change. It asks for a different kind of login, last week's coding conversations are missing from the sidebar, and the organization picker offers his personal workspace next to the company's.

All three follow from his company moving Claude Desktop to a third-party (3P) deployment with Claude Console sign-in. From the app's next launch, people sign in with Claude Console and have no way to switch the app to a claude.ai account. The Code tab stops listing sessions that were started with a claude.ai account.

The picker is something for administrators to note. Users can choose any Console organization, a personal one included, even when Claude Code's `forceLoginOrgUUID` is set. To narrow that choice, IT keeps the device on its managed profile.